**Roughly a sixth, then a fifth, of output went to thinking**

Thinking does not have to dominate an agent's output. In one measured conversation, it took 99 of 595 output tokens on the opening question about product MUG-7, about 17 percent, and 148 of 733 on the MUG-9 follow-up, about 20 percent. Each pair sums all Claude API requests in that turn, and the thinking count sits inside the output count. These are samples from a single run of Anthropic's example inventory agent on Claude Opus 5.5.